# How Claude Desktop on 3P Stores Claude Tab Conversations

Claude Desktop on third-party (3P) keeps its data on the device, in an application-data directory: `~/Library/Application Support/Claude-3p/` on macOS, `%LOCALAPPDATA%\Claude-3p\` on Windows, and `~/.config/Claude-3p/` on Linux. The conversation history of the Claude tab lives in the `local-agent-mode-sessions/` folder of that directory.

**One file and one directory per session.** Each session consists of a `local_<uuid>.json` file and a working directory.

**Scope.** The history is scoped by two values, the device identifier and the organization ID. The device identifier is the random value in the `ant-did` file, which sits in the application-data directory itself. The person who is signed in to the app plays no part in the scope.

**The working directory.** Three items in a session's working directory are worth knowing by name:

- `uploads/` has copies of the files attached to the conversation, and copies of long pasted texts.
- `outputs/` receives the files that Claude creates.
- `audit.jsonl` is the session audit log, which covers one task or one Chat conversation.

**Data above the level of a session.** Some files under `local-agent-mode-sessions/` belong to a project and not to a single conversation. The memory notes of a project are Markdown files in `local-agent-mode-sessions/.../spaces/<projectId>/memory/`. Claude tab sessions inside the project both read and update those notes. From Claude Desktop 20.10192.0 on, sessions outside the project can read them by default as well.